The five-step caching workflow applies when Claude API prompt caching is added to existing code or optimized there.

1. Trace the prompt assembly path: find where `system`, `tools` and `messages` are constructed and every input that flows into them.
2. Classify each input by stability.
3. Check that rendered order matches stability order.
4. Place `cache_control` breakpoints at stability boundaries.
5. Audit for silent invalidators, meaning inputs that break the cache unnoticed.

Breakpoint placement is the fourth step, after the inputs and their order are understood.